If adaptive thinking is needed from a 4.x Sonnet model, the choice is Claude Sonnet 4.6 (`claude-sonnet-4-6`), which takes `thinking: {"type": "adaptive"}` as well as the legacy budget form `thinking: {"type": "enabled", "budget_tokens": N}`. A workload still running Claude Sonnet 4.5 has only the budget form, known as manual extended thinking, and can run only on Amazon Bedrock (`bedrock-runtime`), as the model is retired elsewhere. On both models, leaving `thinking` out of the request means no thinking happens.